Reading traces from a hair-salon appointment assistant, a developer notices reasoning ahead of nearly every answer, including the reply to "Thanks, see you Friday." She never configured effort and suspects a bug in her integration.

The integration is behaving as expected. Claude Fable 5.2 always has adaptive thinking on, and the effort parameter controls how deep that thinking goes. With no effort set, the API uses `high`. At `high` and above, meaning `high`, `xhigh`, and `max`, Claude Fable 5.2 thinks before almost every reply.

Her latency and cost estimates for those three levels should assume thinking on nearly all turns, short ones included. If simple exchanges such as confirmations take too long or cost too much, she can run those turns at a lower effort level and keep `high` for untangling difficult scheduling conflicts.